**Need plain answers from Opus 5, no reasoning step**

*Beginner question. Claude Opus 5 thinks by default, and I want that off. What JSON do I add?*

Set the `thinking` type to `disabled` and keep effort at `high` or below. Effort lives in `output_config` in the Messages API body:

```json
"thinking": {"type": "disabled"},
"output_config": {"effort": "high"}
```

Watch the pairing. Claude Opus 5 returns a 400 when disabled thinking is combined with effort `xhigh` or `max`, so those two levels require thinking to stay on. This off switch also doesn't carry over to Claude Opus 5.5, Opus 5.6 or Sonnet 5.6, which reject `disabled` at every effort.